**Which part of the Palmate plugin for Claude fits which need**

The Palmate plugin for Claude includes four components: a connector, a skill and two commands. This guide matches each one to a need.

| Need | Component | Name |
|---|---|---|
| Connecting to api.palmate.ai | Connector | Palmate |
| Reading or analysing bot conversations, statistics and reports | Skill | palmate |
| Asking for a change to a bot or project | Command | `/change-request` |
| Checking on change requests | Command | `/request-status` |

**If the question is what the plugin connects to,** look to the connector. It is named Palmate, with a capital letter, and api.palmate.ai is the address it connects to.

**If the conversation concerns a chatbot, live support or WhatsApp business messaging,** the palmate skill is the matching part. According to its description, it should be used whenever the user mentions any of those topics or Palmate itself. Besides bot conversations, statistics and reports, the description names WhatsApp templates and contact lists among the things it covers.

**If something about a bot or project should be different,** choose `/change-request`. That command asks Palmate for the change, and the request it makes is known as a change request.

**If a request has already gone to Palmate,** choose `/request-status`, which checks the status of the user's Palmate change requests.

The connector and the skill are easy to confuse because their names differ only in capitalization: Palmate is the connector, and palmate is the skill.